A paralegal has heard that an Anthropic course included material on long, detailed prompts for her line of work. She wants to know which part it was and whether it was a lesson or an assignment.

The material is in Chapter 9 of Anthropic's Prompt Engineering Interactive Tutorial, titled Building Complex Prompts (Industry Use Cases). The chapter lists these parts:

- Complex Prompts from Scratch - Chatbot
- Complex Prompts for Legal Services
- Exercise: Complex Prompts for Financial Services
- Exercise: Complex Prompts for Coding
- Congratulations & Next Steps

The legal services part comes second, after the chatbot prompt built from scratch, and it is not labeled as an exercise. Only the financial services and coding parts are. Chapter 9 is the last numbered chapter in `anthropics/prompt-eng-interactive-tutorial`, a tutorial that is no longer maintained because its models have been retired.